A nightly job for a bowling league's rules assistant compares each uploaded document's end date with the current time and flags anything in the past as stale. Strangely, it flags the permanent rulebook, which was uploaded to Claude with no time limit at all.

The cause is how the Claude API Go SDK represents Files API metadata. `ExpiresAt`, the field holding a file's expiry time, is the zero `time.Time` when the file has no expiry. Go's zero time lies far in the past, so a plain date comparison treats it as long expired. The job should test for the zero value first:

```go
if meta.ExpiresAt.IsZero() {
    fmt.Println(meta.ID, "has no expiry")
}
```

Here `meta` is the value that `client.Files.Upload` returned. This applies to `client.Files` with no beta header, which needs SDK 1.65.0 or later.